`TelemetryDestinationTracesParams` is an object in the Claude API's Telemetry Destinations endpoints. A telemetry destination is an OpenTelemetry destination registered for an organization, and this object carries the settings for the traces it receives, in the form that a create or update request sets them. Omitted fields are treated differently in the two requests. On create, a field that is left out takes its default. On update, a field that is left out keeps its stored value.

```
TelemetryDestinationTracesParams object
```